**Q: New to the Claude Agent SDK for TypeScript. Can Claude show the artifact pages my teammates shared with me, or only my own?**

It can show either set, or both. The `Artifact` tool, which is off by default in Agent SDK sessions, enumerates published artifacts when `action` is `"list"`. The `scope` field picks the set:

- `"mine"`, the default, covers artifacts the user owns.
- `"shared"` covers artifacts other people shared with the user.
- `"all"` combines the two.

```json
{ "action": "list", "scope": "shared" }
```

A list call accepts only `limit` and `scope` alongside `action`. Publish fields such as `file_path` or `title` may not accompany it. If teammates' pages are missing from a listing, check whether `scope` was omitted.